Half an hour after blocking Claude's phone apps, an owner at a recruiting firm sees a snippet of a Claude reply light up a recruiter's lock screen. Another recruiter is still talking to Claude by voice. She suspects the change failed.

These are current limitations of the Mobile app restriction setting on Team and Enterprise plans. Push notifications may keep arriving, including short previews of Claude's responses and iOS Live Activities. A voice call that was already open runs until it ends, for up to about an hour. In Claude Duet's mobile apps, dictation, read aloud and new voice calls may still work. In Claude for iOS and Claude for Android, dictation and read aloud may occasionally work too.